**Why "You declined" can be the wrong message**

Telling a user "you declined the request" may be false. In Sign in with Claude, a Beta Service, a person who is unable to approve the request comes back to the redirect URI with the same error value as a person who chose to refuse. An app therefore shouldn't infer intent from it. The correct handling is to stop the flow and say only that signing in wasn't completed. This applies whenever the callback includes the `error` parameter, including when its value is `access_denied`.